**Troubleshooting the Claude Managed Agents reference custom tool loop (TypeScript)**

These entries cover the reference loop, the reconnectable client pattern for answering custom tool calls (tools that your own code runs) in Claude Managed Agents sessions, a beta feature reached through `client.beta.sessions`. It requires `@anthropic-ai/sdk` 1.19.0 or later.

**The loop exits as soon as it starts.**
At startup the loop reads the session's event history. If the most recent turn there has finished, it ends at once. Send the `user.message` first and start the loop afterwards. The simple streaming loop uses the reverse order (stream open, then message), so code ported from it needs reordering.

**A tool ran twice after a crash.**
This is expected. When the client process dies while a tool is running, the restarted loop runs that tool again. Write every custom tool so that repeating it is safe.

**An approval prompt closed before the user answered.**
The loop treats the first processed `user.tool_confirmation` event for a call as the decision, no matter who sent it. A second client or an earlier run of your process may have approved the call. An allow ends any prompt still open for it.

**A prompt or tool keeps going after it should have stopped.**
The loop passes an `AbortSignal` as the third argument to the two functions that you write:

```typescript
const approved = await approvedByUser(call.name, call.input, signal);
text = await callTool(call.name, call.input, signal);
```

`approvedByUser` asks your user for a decision, and `callTool` executes the tool. Check that both watch `signal` and stop their work when it aborts.